Three kinds of objects get created when Python code works with Claude Managed Agents: environments, agents and sessions. Each has its own method on the SDK client, all reached through `client.beta`:

- Environments: `client.beta.environments.create`
- Agents: `client.beta.agents.create`
- Sessions: `client.beta.sessions.create`

To have these methods available, a developer installs Anthropic's Python SDK, which is published under the package name `anthropic` and imported under that name too. Running `pip install anthropic` adds it to the project.